**Walkthrough: a report is created and emailed in the same turn**

Suppose an application on the Claude Messages API gives `claude-opus-5-6` two custom tools, `create_report` and `send_report`. One response arrives with both `tool_use` blocks, `toolu_01` and `toolu_02`, although sending needs a finished report. The API prescribes no execution order, so the developer picks one.

*Path A: sequential, stopping on the first failure.* This is a valid strategy for calls with ordering dependencies. If `create_report` fails, `send_report` never runs, yet it still needs a `tool_result` marked `is_error: true`:

```json
{
  "role": "user",
  "content": [
    {"type": "tool_result", "tool_use_id": "toolu_01", "is_error": true,
     "content": "create_report failed: data query timed out."},
    {"type": "tool_result", "tool_use_id": "toolu_02", "is_error": true,
     "content": "Not executed: the preceding create_report call failed."}
  ]
}
```

*Path B: concurrent.* Both tools start together, and `send_report` fails since the report does not exist yet. Pass its natural error message along with `is_error: true`:

```json
{"type": "tool_result", "tool_use_id": "toolu_02", "is_error": true,
 "content": "Report not found."}
```

Claude will issue the `send_report` call again on its next turn.

On either path, the two results travel in one user message directly after the assistant turn, in the shape `{"role": "user", "content": [tool_result_1, tool_result_2]}`. One message per result is the wrong format and reduces parallel tool use.

Should such pairs keep appearing, add a sentence to the system prompt: "Only batch tool calls that are independent of each other." It lowers the frequency of dependent calls in a batch, so the error handling from path A or B stays in place.